The header value `user-profiles-billing-2026-10-01` belongs only on some Claude API requests: those that send `billing_policy` need it, and other requests don't. It is the beta header for Linked billing, which lets a customer's Claude organization pay for an app's usage. Claude Platform OAuth is a Beta Service, meaning prerelease software. Its endpoints, parameters and behavior can change during the beta, and it might not be suitable for production use.